**Does the countdown on a temporary Claude upload restart each time I use the file in a message? I was hoping to push it back later if needed.**

The expiry is counted from the upload, and it can't be changed later. In the Claude Files API you choose the lifetime once, with `expires_in_seconds`. This Python example (SDK 0.124.0 or later, no beta header) keeps a file for one day:

```python
import anthropic
from pathlib import Path

client = anthropic.Anthropic()
temporary = client.files.upload(
    file=Path("report.pdf"),
    expires_in_seconds=86400,
)
print(temporary.expires_at)
```

The value must be a whole number from 3,600 to 7,776,000 seconds. Pick one that covers all your planned use, since a message referencing an expired file fails. Expiry is not a guaranteed-deletion control.